A consultant who sets up sales tools for dentists, printers and plumbers notices that "all open leads" means something different in each client's system. She wants to know where the prospects actually live.

The CRM field mapping in Anthropic's Small Business plugin (`crm-of-record.md`) defines the lead pool separately for each CRM:

- HubSpot: Contacts filtered by `lifecyclestage` = `Lead`/`MQL`.
- Salesforce: the `Lead` object with `IsConverted = false`. The filter is needed because a converted lead's row persists and must be excluded.
- Zoho CRM: the `Leads` module, which is a separate module and not a stage on a contact.

Monday.com has no lead object at all; its board-as-CRM shape is covered in the plugin's crm-autopilot skill. The mapping notes that HubSpot, Salesforce and Zoho model leads differently and that this difference matters more than the field names.